**Running a Claude Code channel session unattended**

Leaving Claude Code to react to channel events with nobody watching raises a practical problem, since each permission prompt holds the session until someone responds. Most of those prompts can be skipped, with two cautions. The setup belongs only in an environment you trust, and certain actions are not auto-approved in any mode, so those limits remain in force. For unattended use of channels, which are in research preview, the flag that does this is `--dangerously-skip-permissions`.